An agency builds an automated QA agent on Claude Managed Agents. Inside its cloud sandbox, the agent runs a client's test suite, which calls the Claude API with the client's own key from a different organization. Some runs have started failing on those calls, while others still pass.

The sandbox's network setting explains it. On December 15, 2026, the Claude API started rejecting more calls from Managed Agents cloud sandboxes whose network access is `limited`. Calls made with another organization's API key or token are one example of what gets rejected.

The inconsistency comes from the rollout: the errors reach sandboxes in stages, so a run that works today doesn't show that the call is unaffected. The agency should list the Claude API calls made from its `limited` sandboxes, compare them with the restrictions Anthropic documents for limited sandboxes, and move the affected calls as described there.